**Q: We're designing our own agent evals. How does Jane Street grade AI agents internally?**

Jane Street's internal evaluations compare an agent's output against work that the firm's own engineers have already done, according to Anthropic's case study. They grade that output on three things: quality, accuracy and trustworthiness. The trading firm watched model capability climb quickly on these tests. Models that once passed just 1% of them eventually outgrew them, so Jane Street built a harder agentic coding evaluation. That harder evaluation is the one on which Claude Fable 5.1 improved on Claude Fable 5's score by 32%.